# Review of two draft messages about Claude directory submissions

A teammate drafted two emails to Anthropic about submissions to the Claude directory and asked for a review before sending them.

**Draft 1, about an MCP connector**

```text
To: directory@anthropic.com
Our connector seems stuck. What do you need from us?
```

The address is wrong for this kind of submission. MCP connector questions go to `mcp-review@anthropic.com`. The message may also be unnecessary, because the developer portal shows the connector as **In review**. That status, like **Scanning** for plugins, means Anthropic acts next and nothing is waiting on us. A reviewer who needs anything emails our primary contact, so check that inbox first. Had the status been **Draft**, nothing would have been sent to Anthropic at all, though a draft that was sent back and saved again can hold a note from Anthropic.

**Draft 2, about a plugin bundle**

```text
To: directory@anthropic.com
Our plugin isn't in the directory. Please relist it.
```

This address is valid for plugin bundles, but replies can be delayed. The alternative is to open the plugin in the portal, open its menu, and select **Get help** or **Contact Anthropic**. The word "relist" doesn't match our status either. **Relist plugin** is what we would select for a **Delisted** plugin, one that isn't visible in the directory. Ours shows **Not live yet**: it's marked published, nothing is listed, and Anthropic's directory team has to list it.

Both drafts omit the three details Anthropic asks for, which are the listing's name, the organization we submitted from, and the status the portal shows.